**Our network goes through a proxy that inspects TLS. Did Claude Code 2.1.319 change anything we should reconfigure?**

Two proxy behaviors changed in Claude Code 2.1.319.

First, where the host manages the network, settings files can no longer set `CLAUDE_CODE_PROXY_RESOLVES_HOSTS`. Move it into the process environment.

Second, the automatic certificate repair that Claude Code performs behind a TLS-inspecting proxy no longer runs when `ALL_PROXY` is the only proxy variable set. Set `HTTPS_PROXY` to the proxy's http:// URL instead.

Look in two places: your settings files, for `CLAUDE_CODE_PROXY_RESOLVES_HOSTS`, and your environment, to see whether `ALL_PROXY` stands alone.